**Effort: up or down when thinking misbehaves?**

*I have two opposite complaints on the Claude API. Some replies show no reasoning at all, and others reason so long that the answer gets chopped. Which way do I turn effort?*

Each complaint has its own direction. For replies that came back without a thinking block, raise effort, provided those requests needed more reasoning. For replies that ended with a `stop_reason` of `max_tokens` after reasoning that the request didn't need, lower effort.

Each rule has a limit. No effort level guarantees a thinking block, since with adaptive thinking Claude skips thinking on requests that it can answer directly. And when a cut-off reply did need its reasoning, lowering effort is the wrong move: raise `max_tokens`, which thinking and text share.